How does an operations team on the Claude API find out that its encryption key was disabled, or that Anthropic's access was taken away, and later that the key is working again? It can receive an event for the cutoff and another for the recovery, although some cases send no event at all. For customer-managed encryption keys (CMEK), these events come through organization webhooks, a feature in beta.